**If–then rules for splitting work across Claude models**

In these rules, an orchestrator is the Claude model that plans and dispatches, and subagents are the lower-cost models that do the delegated parts.

**If each step depends on the one before it,** keep one model. Anthropic's measurements on earlier models (DeepWideSearch and the harder BrowseComp set) all favored the orchestrator's model alone at reduced effort for a single dependent chain, and outside research shows the same pattern.

**If the work fits in one context and has no long cost tail,** the same result applies, so lower the effort rather than delegating.

**If the work exceeds one context window,** divide it and assign one session or one subagent to each part. On Anthropic's defect-search benchmark, Claude Sonnet 5.5 subagents under Claude Opus 5.5 scored about as well as a default-effort Claude Opus 5.5 session per part while costing roughly a third less.

**If you are tempted to upgrade that orchestrator,** note that swapping in Claude Fable 5.2 raised the cost by 19% and left the score about where it was.

**If the task is coding and the subagents would be Claude Haiku 5.5,** try lower effort before them. On an internal coding benchmark on Claude Managed Agents, adding them to Claude Opus 5.5 at `medium` with a short delegation prompt saved 32% per attempt and gave up about 4 percentage points of pass rate (95% interval 1.3 to 7.1), roughly what a blend of `low` and `medium` without subagents would deliver at that cost.

**Whichever rule applies,** confirm it in four steps: score a traffic-weighted set of tasks from production logs, baseline model tiers across effort levels, add a multimodel strategy only for a gap that effort leaves open, and shadow the winner on part of the traffic before cutover. Keep the suite running after the switch.